When a user asks Claude to explain their glucose, meal or lab data from Levels, the explanation draws on two bodies of writing: Levels' own blog and its biomarker guides. That is the claim Levels makes in its Claude marketplace listing, which calls the feature "Grounded answers". The feature is part of the Levels connector, which lets users ask about their data in plain language.